**My self-hosted worker for Claude Managed Agents wants a credential. Where do I get it, and what variable does it go in?**

The credential is called the environment key. After creating an environment with `config: {type: "self_hosted"}`, open that environment's page in the Console and generate the key there. It has the form `sk-ant-oat01-...`, and you hand it to the worker through the `ANTHROPIC_ENVIRONMENT_KEY` environment variable.

A Python SDK worker reads the variable and uses it as the client's auth token:

```python
import os
from anthropic import AsyncAnthropic

environment_key = os.environ["ANTHROPIC_ENVIRONMENT_KEY"]
client = AsyncAnthropic(auth_token=environment_key)
```

The same value is passed to `EnvironmentWorker`, the SDK's polling and tool-execution helper, as `environment_key`.